**What survives in `content` after a server-side fallback**

Finished blocks written by the refusing model are kept in `content` when a fallback model steps in, but a block cut off by the refusal is not. An application that already showed the cut-off block should take it off the display. These rules apply to Claude API requests that combine server-side fallback with the Resumable Messages beta (`resumption-2026-10-08`). Streaming clients will see the dropped block's `index` reused by the `fallback` block, and they can recognize the block to drop because it closes with `incomplete: true`.